**Q: I've isolated a Claude Code self-hosted runner and found its cgroup directory. What do I actually read to get the session's peak process count, and what if the file isn't there?**

Put one session through a representative build. If the runner's cgroup directory contains `pids.peak`, read that file once the build is done; it gives the peak of processes and threads. Where `pids.peak` is missing, sample `pids.current` every second for the length of the build and keep the largest value you see. That sampled figure should be treated as a low estimate, since a spike that falls between two reads is never observed. Self-hosted environments, where these runners execute Claude Code cloud sessions, are in public beta on Team and Enterprise plans.